**New to the Admin API. My invite request came back 403. Where do I look to find out why?**

Check `error.details.error_code` in the response, which is where errors for sensitive actions carry their code. Sensitive actions are requests, such as invites, that can change access, weaken protections or move data in a Claude Console organization. If the code is `api_key_sensitive_actions_disabled`, the request went out with an API key.

Send an access token with the `org:admin` scope instead, and clear the key from your environment:

```bash
unset ANTHROPIC_API_KEY
```

That second step is necessary: when both a key and a token are set, the SDK and the `ant` CLI send the key, and the same 403 comes back.